An engineering manager named Tomás has been asked to explain, in a few lines, what his team would gain from linking their coding assistant to their design files. He needs the capabilities stated accurately, with the claims attributed.

The Figma plugin for Claude Code has a listing in the Claude plugin marketplace, and that listing names four things users can do. They can access design context, extract component information, retrieve design tokens (named design values, such as colors), and translate designs into code. The listing describes that code as "production-ready code with pixel-perfect fidelity." Tomás should present that phrase as the listing's own description. All four abilities rest on one connection: the plugin links Claude Code directly to the team's Figma design files.